Named parameters are how the Anthropic PHP SDK accepts optional arguments in calls to the Claude API. Any parameter that has a default value must be set by name. In the call below, each argument is written as `name: value`, including the optional `requestOptions`:

```php
$result = $client->messages->create(
    maxTokens: 1024,
    messages: [['role' => 'user', 'content' => 'Hello, Claude']],
    model: Model::CLAUDE_OPUS_5_6,
    requestOptions: RequestOptions::with(timeout: 60),
);
```